A developer building a real-time application in mid-October 2025 had a newly launched Claude model described as ideal for that job. The same model was put forward for cost-sensitive deployments that required strong reasoning and for high-volume processing. Anthropic credited it with near-frontier performance and ranked it as the most intelligent and fastest Haiku model to that point. It was Claude Haiku 4.5, launched on October 15, 2025.